A user who has already linked Claude to Notion in Claude.ai finds that link available while building slides in PowerPoint as well. The same holds for Google Drive, Confluence or any other integration the user configured there. These integrations, which give Claude direct read and write access to a tool, are named connectors, and the Claude for PowerPoint add-in inherits whichever ones were set up in Claude.ai.